Amara leads a small research team and is used to splitting a job among people with different expertise. Her experimental agent handles every part of a task alone, and her workaround is to open separate chats for each part and carry the results between them by hand.

Stage 2 of the Agent SDK Workshop's guided demo (anthropics/agent-sdk-workshop) shows how an agent hands work off by itself. In this demo, one agent repeats one task over four stages while the participant changes a single switch between runs. For stage 2, Amara flips `ENABLE_SUBAGENTS` in `config.py` and re-runs `./workshop demo`. The toggle uses two pieces of the Claude Agent SDK for Python, `AgentDefinition` and the `Task` tool. What unlocks is delegation: the agent passes work to sub-agents, the specialists it can call on. She writes no code to see this.